**Briefing: the Tinysend plugin on the Claude marketplace**

Tinysend is a plugin listed on the Claude marketplace for people who run newsletters on tinysend. Its listing states the purpose in one line: "Write, send and follow your tinysend newsletters." The maker named on the listing is system operator, and the page offers an "Add to Claude" button.

*Developer tier.* The listing shows a developer tier for the plugin, and Tinysend's tier is Verified. In the marketplace's wording, "Verified plugins come from developers whose identity Anthropic has verified." The label therefore concerns who the developer is. For Tinysend, it means that Anthropic has verified the identity of system operator.

*What is included.* The plugin bundles three components, one connector and two skills:

- The connector is also called Tinysend, and it connects to mcp.tinysend.com.
- The skill tinysend-newsletters deals with newsletters, their issues and their subscribers.
- The skill tinysend-onboarding is for getting started with tinysend.

The name appears in two capitalizations. "Tinysend" with a capital letter names the plugin and its connector, while the listing writes "tinysend" in lowercase when it refers to the newsletters and in both skill names. Someone checking that they have found the right plugin can look for system operator as the maker, the Verified tier and the address mcp.tinysend.com.